A biostatistician running Clinical Trial Forecast, the Claude Science skill in the anthropics/life-sciences repository that estimates whether a registered trial will meet its goal, opens the prompts/ folder and finds templates with blanks written as {{placeholder}}. She wonders whether each helper agent has to type the trial's details into those blanks itself.

The helpers do not fill them by hand. A script, scripts/ft_tools.py, writes each step's whole prompt to a file, with every {{placeholder}} already filled from project.json and from the files on disk. The step's brief, which is the set of instructions a helper receives for that step, names the file. The helper's instruction is short: "Read the file and follow it." To see the text a given step worked from, she opens the file that its brief names.